**When Claude Code can't fetch your plan limits**

The request Claude Code makes for plan limits sometimes fails, usually because the usage endpoint is rate limited. `/usage` then reports the failure in a note and keeps displaying any usage bars it has on hand. Press `r` to try again. If those bars come from a copy stored on your machine no more than 60 minutes ago, the note that tells you so is `Showing last-known usage`.